**Four outcomes of a refresh attempt during credential validation**

A refresh-token exchange attempted while a Managed Agents vault credential is validated in the beta Claude API has four possible outcomes, reported in `status`: `"succeeded"`, `"failed"`, `"connect_error"` and `"no_refresh_token"`. Only a `failed` status comes with the HTTP error response captured from the token endpoint. That response sits in the nullable `http_response` field, which is not populated for the other three outcomes. Both fields belong to `BetaManagedAgentsRefreshObject`.